**Q: Honest question: if Claude Tag is running ongoing work for us, what's left for me to do all day?**

A: Your role changes from giving task-by-task direction to setting goals and directing larger projects. The work divides three ways when Claude Tag runs an ongoing job. You set the standard once, Claude handles the routine cases, and you review only the decisions that matter. On a launch, for example, you might tell Claude that it owns keeping the team unblocked and should gather missing information itself, while anything about scope, timeline or a real trade-off comes to you.